A data scientist works on a MacBook at home, an Ubuntu server at the office, and a Windows laptop where she does everything inside WSL, the Windows Subsystem for Linux. She wants Claude Code on all three and expects to hunt down three separate installers.

One command covers them. The native install of Claude Code, which is the recommended method, uses the same line on macOS, Linux and WSL:

```bash
curl -fsSL https://claude.ai/install.sh | bash
```

She opens a terminal on each machine and runs it; on the Windows laptop that means her WSL terminal. Nothing appears to move while Claude Code downloads, because the command shows no progress. When the installer finishes, she opens a new terminal window and runs `claude --version`, which prints a version number on a working installation.